A developer at a property-management firm wants to try an agent against the private work-order service without writing API code. The service is already behind an MCP tunnel on Claude Platform (research preview), which connects a workspace to private Model Context Protocol (MCP) servers.

Claude Managed Agents can use it from the Claude Console:

1. Open the Sessions page (`platform.claude.com/sessions`), create a session, and choose **Create new agent**, which makes the MCP server list editable.
2. Under **MCP servers**, click **MCP server** and open the dropdown.
3. Pick the tunnel. Enter the **Subdomain** that your proxy, the routing component in your network, sends to the work-order server, and the **Path** that server expects.
4. Check the **Resolves to** line for the exact URL.

Tunnels are listed first, above the public connector catalog, when they belong to the session's workspace and have at least one active certificate.